Owen, an organization Owner at a logistics firm, wants to package read access to BigQuery together with one repository so Claude can use both in his analytics channels in Slack. He keeps looking for a save button after each item he adds.

He is building a Claude Tag bundle, a named set of access that Claude takes on wherever it applies. In **Organization settings > Claude Tag**, he selects the **Bundles** tab under **Claude's access** and clicks **Add**. The **Create a bundle** dialog takes a **Name**, an optional **Description**, a **Color**, and an **Icon**; **Create** opens the bundle's page. Under **What's in it**, **Add** offers **Connector**, **Repository**, **Domain**, or **Plugin**. Each item saves as soon as it's added, so there is no button to find. The BigQuery connector he adds there applies only where the bundle applies.